**Q: Does `/mnt/memory/` go read-only in a `limited` sandbox?**

Not because of the Claude API restrictions. In Claude Managed Agents (beta), memory stores are mounted under `/mnt/memory/`, and an agent in a `limited` cloud sandbox can still read and write files there. What it may do in a given store is set by that store's access mode.

The memory restrictions apply only to requests sent to the Claude API from the sandbox. A request that creates, updates or deletes a memory or memory store, archives a store, or redacts a memory version already fails with 403 for a key from any organization. An agent that writes a file into a mounted store whose access mode permits writing is unaffected by that error.